The `mcp-tunnel` Secret is where setup stores the certificate authority (CA) and server certificate for a Helm install of a Claude Enterprise MCP tunnel. Four others may exist: `tunnel-connect` (connect token), `tunnel-setup` (setup token), `tunnel-ca` (your own CA) and `tunnel-tls` (your own server certificate). A name changes when you replace a connect token or your own CA. When removing the install, list the Secrets and edit the delete command to name each one found:

```bash
kubectl -n mcp-tunnel get secrets
kubectl -n mcp-tunnel delete secret mcp-tunnel tunnel-connect
```